**My fallback counter undercounts**

*I count fallback-served replies by searching `response.content` for `type: "fallback"` blocks, on `claude-fable-5-2` with the `fallbacks` beta. I thought that caught all of them. Does it?*

It misses sticky turns, which carry no `fallback` block. The served-by signal on the Claude API lives in `response.usage.iterations`: look for an entry of type `fallback_message`. Combine it with `stop_reason`, since the fallback model can itself refuse, and in that case it did not serve an answer. In the TypeScript SDK:

```typescript
const fallbackRan = (response.usage.iterations ?? []).some(
  (entry) => entry.type === "fallback_message",
);
if (fallbackRan && response.stop_reason !== "refusal") {
  console.log(`Served by ${response.model}`);
}
```

When both conditions pass, `response.model` holds the name of the model that served the response. Base your counter on this test.